**Q: With `.asResponse()` in the Anthropic TypeScript SDK I'm getting the raw fetch `Response`, so I figured I should check its status for 4xx and 5xx myself, like plain fetch. Right?**

Not for error statuses. When the Claude API responds with an error status, `.asResponse()` throws an `APIError` instead of handing back the `Response`. `.withResponse()`, which returns the raw response together with the parsed data, behaves the same way.

Handle failures in a `catch` block. The error's `status` and `headers` properties hold the response's status and headers:

```typescript
try {
  const response = await client.messages
    .create({
      max_tokens: 1024,
      messages: [{ role: "user", content: "Hello, Claude" }],
      model: "claude-opus-5-6"
    })
    .asResponse();
} catch (err) {
  if (err instanceof Anthropic.APIError) {
    console.log(err.status);
  }
}
```